Existing customers of a live Linked billing app in the Claude Platform OAuth beta aren't cut off while an edit waits for Anthropic's approval: their links hold and billed requests continue to succeed. Two things do differ during the wait. Adjusting a spend cap falls under the rules for caps while testing. Unlinking is also harder to reverse, since the only way for that customer to reconnect is through someone named on the **Test users** list.